IT departments and admins are the intended audience for a feature that lets an organization's software read its current members' course enrollment records. An organization needs to be on a Claude Enterprise plan and be eligible; on Enterprise plans, Anthropic states that the feature is generally available. The feature is the Admin API's read-only access to Claude Academy enrollments.